**Sending files and working with subsessions in the Zoom Video SDK for Windows**

File transfer has three classes in the Windows API reference that the Zoom plugin includes in Anthropic's knowledge-work-plugins repository. Sending uses `IZoomVideoSDKSendFile`, receiving uses `IZoomVideoSDKReceiveFile`, and base info about a transfer is `IZoomVideoSDKFileTransferBaseInfo`. Subsessions have four. Help requests go to the handler `ISubSessionUserHelpRequestHandler`, a participant is an `IZoomVideoSDKSubSessionParticipant`, a user is an `ISubSessionUser`, and the subsession kit is `ISubSessionKit`.